**Is there a separate package to install for Claude Managed Agents on Amazon Bedrock? One of our services also can't take an SDK dependency at all.**

No extra package is needed. The packages used for Claude in Amazon Bedrock also include the client for Claude Managed Agents, which is in beta on Bedrock. Install the latest SDK version with the same commands you would use for Claude in Amazon Bedrock. If the SDK is already in your project, upgrade it with your package manager.

The service without an SDK can call the REST API directly. You'll find the link to its reference in AWS's guide to Claude Managed Agents, at `https://docs.aws.amazon.com/bedrock/latest/userguide/claude-managed-agents-bedrock.html`.